The `Me` object is a Common Room object that includes the user's company name and title. In the Common Room plugin, part of the partner-built folder of Anthropic's knowledge-work-plugins repository, the reference file my-company-context.md makes fetching `Me` the first of five steps for gathering context about the user's own company. The later steps are a Common Room lookup, web search, a check of the session context, and asking the user once.